Skills that roll up a portfolio need a parseable format, and lawyers need files that they can read and edit. Anthropic's `litigation-legal` plugin (claude-for-legal repository) meets the first need with YAML for its log of matters and the second with markdown for the files of each matter. Neither involves anything proprietary, since the log and the matter files alike are stored as plain text.